**Two different 401s in my Zoom integration: `invalid_token` and `unauthorized`. Difference?**

One means a bad token and the other means no token. The authorization-patterns reference in the partner-built Zoom plugin for Claude lists both among its common authorization errors. `invalid_token` means that the token has expired or been revoked, and the fix is to refresh the token or re-authenticate. `unauthorized` means that no token was provided, and the fix is to include the Authorization header on the request. Since both share status 401, the error name is what tells you which of the two fixes applies.